Each of the eighty test questions for a board-game rules referee looks reasonable when read alone. The designer, whose app calls the Claude API, checked the wording and answers herself and considers the job finished. Yet her two candidate prompts both get nearly everything right, and she still cannot choose.

The task design checks in Anthropic's eval health checklist work at two levels. For individual cases they examine what is being asked and what counts as correct. For the set as a whole they examine whether it can distinguish between the systems being compared.

Her review covered the first level only. The remaining task design question is about the eighty cases together: can they tell her two prompts apart? She should examine that before treating the near-tie as evidence that the prompts are equally good.